An events company has Wei maintaining a Mac app with its own meeting interface. Two complaints arrive in one week: the interface misbehaves after a refactor moved some setup code around, and one attendee could not record a session. Wei wants to know where to look for each.

The macOS Lifecycle Workflow reference in the Zoom plugin for Claude narrows both. Among its failure domains for the Zoom Meeting SDK, it lists "Delegate/controller ordering issues in custom UI mode," tying ordering problems to that mode specifically. Wei's app runs in custom UI mode, so he reviews the order of its delegate and controller code first.

The recording complaint matches another entry: "Feature-level permission or role mismatch (recording, breakout, webinar)." Recording is one of the three features named there, alongside breakout and webinar. Wei checks the attendee's permission and role against what recording calls for.